`whe_` is the prefix on the top-level `id` of a Claude Managed Agents webhook event, as in `whe_9d5c1f7e...`. That value identifies the event itself. The session that a session event concerns has a separate identifier in `data.session_id`, and it looks like `session_01XYZ...`. The first is the value to deduplicate on, and the second is the one to use when fetching the session.

```json
{
  "id": "whe_9d5c1f7e...",
  "data": { "session_id": "session_01XYZ..." }
}
```

The payload above is abridged to these two fields.